**Q: What exactly receives EFS approval: our organization, the workspace, or the customer? I'm trying to model this in our database.**

Model it on the customer's user profile. Onboarding a customer to Enterprise Frontier Safeguards (EFS) is a request that Anthropic approve that user profile, so the approval is per customer and attaches to the profile.

Having EFS on in a workspace doesn't approve anyone who sends traffic through it. Until Anthropic approves a given customer's user profile, it can refuse that customer's requests in a workspace with EFS on. For your schema, store the user profile ID alongside the customer record, and read the approval state from `programs.efs.status` on that profile.